A rooftop solar installer hard-coded a separate "best region" report because its assistant handled only one regional lookup at a time. Each new comparison means writing another report.

Programmatic tool calling on the Claude API lets Claude Opus 5.6 write that iteration itself. Include the code execution tool (`code_execution_20260120` or later) and add `"allowed_callers": ["code_execution_20260120"]` to the `query_database` tool. Claude can then produce Python like this in its container:

```python
regions = ["West", "East", "Central", "North", "South"]
results = {}
for region in regions:
    rows = json.loads(await query_database({"sql": f"<sql for {region}>"}))
    results[region] = sum(row["revenue"] for row in rows)

top_region = max(results.items(), key=lambda item: item[1])
print(f"Top region: {top_region[0]} with ${top_region[1]:,} in revenue")
```

The loop totals each region and prints only the leader. State in the tool description that it returns JSON, so Claude attempts to parse the rows in code.